# Token spend audit: four places to look in a Claude Fable 5.2 deployment

When token use on Claude Fable 5.2 climbs, the effort level of each request type is a good place to begin. Effort is the Claude API setting, from `low` through `medium`, `high` and `xhigh` to `max`, that determines how much the model thinks and how many tokens it uses.

**Anything at `xhigh` or `max`.** Ask for the measurement that justified it. The `xhigh` level brought a slight score increase on Anthropic's internal coding evaluations at the price of many more tokens, and `max` uses many more tokens again, with slow turns. An `xhigh` setting belongs only on the hardest long-running coding and agentic work with a measured gain.

**Routine work at `high`.** The step up from `medium` improved results on most of the coding and knowledge-work evaluations that Anthropic tracks, so `high` often earns its cost. It also takes more tokens and noticeably more time per turn. Run your evals at `medium`, and move down for every request type where they hold.

**Trivial turns.** At `high` and above, Claude Fable 5.2 thinks before almost every reply, even when the user only says hello. If basic requests are slow or cost more than expected, give those turns a lower effort level.

**Subagents.** A subagent is a model session that handles part of a larger task. Intelligent, fast subagents are a high-volume workload that suits `low`. Claude Fable 5.2 does better on coding evaluations at `low` than past models did at that level, and in Anthropic's testing it came close to the scores that Claude Fable 5.1 reached at higher effort.